**Q: The latency guide behind `/claude-api latency-optimize` and a live docs page disagree about a price. Which one do I believe?**

Believe the page, provided it was fetched in the current session. A fetched page wins over the guide.

Claude API latency work treats five kinds of fact as liable to change: availability, parameters, headers, limits and prices. Those are taken from a page fetched during the session, never from the guide's own text or from memory. To make that practical, each lever, meaning each technique for cutting the wait, names its row in a list of live sources that points to the page to fetch. Look up the lever's row, fetch that page, and use the price it shows.